After back-to-back client calls, an advisor named Wei has a transcript, a half-remembered list of promises, and no entry yet in the CRM, the system where his firm keeps client records.

He can give the transcript to `/post-meeting`, a skill in Anthropic's Claude for Financial Advisors plugin. The skill accepts a meeting artifact or transcript and turns it into a CRM note, plus the action items and opportunities it heard. Where a research piece is named, it includes that piece's link.

Nothing is saved straight away, because every write to a client system pauses for advisor approval. The skill shows everything in one batch, Wei approves what he wants, and it writes only the approved items. It then offers to file the record.